**I thought "Stochastic Crystallization" in the algorithmic-art skill started from a fixed grid of cells. Is that how it goes?**

No, it starts from random points. "Stochastic Crystallization" is one of the example philosophies (aesthetic movements to be expressed in code) in Anthropic's `algorithmic-art` skill in `anthropics/skills`, and its idea is "Random processes crystallizing into ordered structures." The technique is randomized circle packing or Voronoi tessellation. The random points evolve through relaxation algorithms, and cells push apart until they reach equilibrium.

For color, the example names three possible bases: cell size, neighbor count, or distance from center. The example that initializes particles on a grid is a different one, "Quantum Harmonics".